Running without a live connection to a CMMS, the system that holds maintenance tickets, is the default case in the downtime record contract of the claude-for-manufacturing plugin. The contract gives its reason: the CMMS it uses as a worked example falls outside the plugin's four supported connectors and has to be added by way of the `custom-connector` skill. That example system is Limble.